**Q: Does Anthropic's product-management plugin have anything for sizing up rival products? How do I start it?**

Yes. The product-management plugin in Anthropic's GitHub repository anthropics/knowledge-work-plugins includes a skill named competitive-brief. It produces a competitive analysis brief about one competitor, several competitors, or a feature area compared across competitors. You start it with a slash command and pass the competitor or feature area as the argument:

```
/competitive-brief $ARGUMENTS
```

Here `$ARGUMENTS` stands for whatever you type after the command, and the skill's argument hint reads `<competitor or feature area>`. The plugin is designed primarily for Cowork, Anthropic's agentic desktop application, and it also works in Claude Code.